**Q: I'm new to Claude Code. I tried to change models halfway through a long chat and got a warning first. Did I do something wrong?**

Nothing is wrong. Claude Code 2.1.108 (April 14, 2026) improved the `/model` command so that it warns you before switching models in the middle of a conversation.

The reason for the warning is prompt caching. After a mid-conversation switch, the next response re-reads the full conversation history uncached, so none of that history comes from the cache for that response. In a long chat like yours, that is a lot of history. The warning comes before the switch so that you know this when deciding whether to change models now.